Ten builds a week come out of CI for a payroll software vendor's release-notes plugin, and the QA lead wants only tested ones to reach colleagues. A pin does this in Claude Enterprise. Once an organization-owned plugin is pinned to a version, new versions from the Plugins API or from a Git synchronization are stored and advance `latest_version_id`, but they are not served until someone chooses them. The pipeline runs in three steps:

```
POST /v1/organizations/plugins/{plugin_id}/versions    # upload the build
# run the tests
POST /v1/organizations/plugins/{plugin_id}             # set served_version_id
```

The last call covers both directions. Setting `served_version_id` to an earlier version rolls back, and setting it to a later one rolls forward. Choosing a version through the API pins the plugin for good, so the team cannot return to having every upload served automatically. Both calls accept the `write:plugins` scope.